# Practice questions on creating an EFS workspace for a customer

The questions concern Claude Platform organizations that create an Enterprise Frontier Safeguards (EFS) workspace for a customer who holds their own bucket.

**1. An Admin API call to create the workspace returns `baa_confirmation_required`. What comes next?**

The workspace gets created in the Claude Console. Normally either the Console or the Admin API can create a customer-linked workspace, but this response leaves the Console as the route to take.

**2. Where does Console creation start, and what is selected?**

It starts with **Create workspace** on the Workspaces page, platform.claude.com/settings/workspaces. The Organization Admin selects **Use this workspace exclusively for one of your customers**, **Enterprise Frontier Safeguards**, the customer's bucket for both storage settings, and the key if there is one.

**3. Can Access Transparency be switched off for that workspace afterward?**

No. EFS turns Access Transparency on for the workspace permanently.

**4. A Java developer writes `externalKeyID`. Is the spelling right?**

That spelling belongs to PHP. The Java SDK uses `externalKeyId`, along with `userProfileId`, `safeguardsStorage`, and `transcriptsStorage`. The PHP SDK uses `userProfileID`, `safeguardsStorage`, `transcriptsStorage`, and `externalKeyID`.

**5. Which two SDKs share identical names for these fields?**

C# and Go do. Both write `UserProfileID`, `SafeguardsStorage`, `TranscriptsStorage`, and `ExternalKeyID`, which correspond to the API's `user_profile_id`, `safeguards_storage`, `transcripts_storage`, and `external_key_id`.

**6. The customer reads a Transcript and finds no tool definitions. Is data missing by mistake?**

It is not a mistake. On Claude Platform, the platform's tool definitions are left out of the customer's Transcripts, and so are its system prompt, MCP server definitions, and output schemas.